**Q: Anthropic's Small Business plugin has a router that picks skills from plain English. If I already know what I want and just ask for a sales brief, what is supposed to happen?**

You should get the brief directly. Under the heading "Direct invocation," the plugin's content-strategy skill instructs Claude: "If the owner asks for a sales brief, run this and return the brief. Don't route them anywhere else." So a business owner who asks for a sales brief is not meant to be handed off to another skill. Claude runs content-strategy and returns its strategic brief on what to push, what to offer and what to hold.